**Our parser reads `id` from the Claude Compliance API's response when we delete a Code Artifact. A teammate says that's the wrong field. Is it?**

Your teammate has a point. In the response of `DELETE /v1/compliance/apps/code/artifacts/{artifact_id}`, the `id` field is deprecated, and `code_artifact_id` is the field to use for the ID of the deleted Artifact. Your parser isn't reading a wrong value, because `id` always has the same value as `code_artifact_id`:

```json
{
  "code_artifact_id": "cart_xyz789",
  "id": "cart_xyz789",
  "type": "code_artifact_deleted"
}
```

Switching the parser to `code_artifact_id` gives you the identical string and moves you off the deprecated field.